`Listevaluations` and `EvaluationDetail` are two operation IDs in the Zoom Quality Management API, both listed under the Evaluations tag in the Zoom plugin's `quality-management.md` reference (Anthropic's knowledge-work-plugins repository). The first lists evaluations and the second views an evaluation's detail:

```
GET /qm/evaluation
GET /qm/evaluation/{evaluationId}
```

Each path spells the resource in the singular, "evaluation", even though the first one returns a list.